Continuing a Claude API conversation after a thinking block is rejected as "bound to a different conversation" takes either an edit or a setting. The edit removes the named block and all subsequent `thinking` and `redacted_thinking` blocks, within that message and in every message that follows, and keeps them out of future requests. The setting is in beta and must accompany the retry and all further requests in the conversation, together with the `thinking-binding-controls-2026-08-01` header. Claude Sonnet 5.5 and Claude Haiku 5.5 need `"type": "adaptive"` for it. Its path is `thinking.block_binding.prefix_mismatch_behavior`:

```json
"block_binding": {"prefix_mismatch_behavior": "drop_block"}
```